A project in which Claude agents read uploaded files from a session sandbox has a platform decision to make but no model restriction. Three choices support the design with all models, namely the Claude API, Claude Platform on AWS, and Claude Models on Google Cloud (Anthropic managed). The fourth platform, Microsoft Foundry (hosted on Anthropic), has no listing for it. The combination being described is Managed Agents using files from the Files API, Claude Platform's store for uploads identified by `file_id`.